**`syncClaudeAiSkills` and `syncClaudeAiPlugins` in Code sessions**

`syncClaudeAiSkills` and `syncClaudeAiPlugins` are keys in Claude Code's managed settings that sync skills or plugins. Claude Desktop v7.37095.0 (2026-11-24) changed Code sessions where either is `false`: they usually start without the skills or plugins that the key syncs. Required plugins and their hooks are among what is left out. Third-party deployments don't get this content.

```json
{
  "syncClaudeAiPlugins": false
}
```